**My 9:00 local task in Claude Code Desktop starts a few minutes late. Every day, same lateness. Bug?**

It's intentional. Claude Code Desktop gives each local scheduled task, the kind that runs on your own machine, a small delay of a few minutes after its scheduled time. The purpose is to stagger API traffic.

The lateness is identical from day to day because the delay is deterministic: a given task always starts at the same offset from the time you set. A task scheduled for 9:00 that begins a few minutes afterward each morning is working as designed.